Without a shared, captured configuration, the skills in Anthropic's Claude for Manufacturing plugin would have to hard-code assumptions or repeat the same questions each time they run. One utility skill prevents that, and although it belongs to no chain, every chain relies on it. That skill is `onboarding`, which is measured on adoption and setup quality rather than on any plant metric.